**Before my Python code requests another page of batches, I want to log what it's about to ask for. Possible?**

Yes. A page returned by a list method in the Anthropic Python SDK has three methods for more granular control than the automatic loop. `.has_next_page()` reports whether another page exists, `.next_page_info()` gives the details with which that page will be fetched, and `.get_next_page()` fetches it:

```python
first_page = await client.messages.batches.list(limit=20)

if first_page.has_next_page():
    print(f"next fetch uses: {first_page.next_page_info()}")
    next_page = await first_page.get_next_page()
    print(len(next_page.data))
```

The `.next_page_info()` line is the log entry you want. This example is async and awaits both the `list()` call and `.get_next_page()`. For non-async usage, remove each `await`.